During a multi-step task, people watching an agent built on the Claude API want a sign that work is under way. One route is to depend on what the API streams while the model thinks, which the thinking configuration's `display` field determines. Another route lives in the application's own code: show the name of whichever tool is current, for example a file search, and update it as the agent moves on. That application-side indicator is a status line, and it mainly improves how long the wait feels.